After finding a directory permissions mistake on a host, the developer of a warehouse restocking assistant corrects it. The affected session still sits `idle` with a `requires_action` stop reason, and the developer considers creating a new one.

The existing session can be recovered. In Claude Managed Agents (beta), a self-hosted worker mounts a session's memory store, the agent's saved files, when it claims the session. A failed mount makes the worker fail the work item and leaves the session idle without an error event.

Recovery takes two steps. First fix the cause on the host, for example by creating `/mnt/memory` and using `chown` to give it to the worker's user. Then send the session a `user.interrupt` event. The session's work is queued again, and the next worker that claims it retries the mount.